Reference docs for a large codebase are generated by a tool that sends many source files to Claude Haiku 4.5. Its author wrote a helper that lowers `max_tokens` whenever the files are big, fearing the request would be refused if input plus output allowance came to more than the 200k-token context window.

On Claude 4.5 models and newer, the Claude API accepts such a request. An oversized sum is no reason for rejection, and a reply that finishes with room to spare ends normally. Only when generation actually reaches the window limit does it stop, with this value:

```
stop_reason: "model_context_window_exceeded"
```

The tool can drop the helper and check for that stop reason to spot cut-off docs. Two limits remain: input that exceeds the window by itself still gets a 400 "prompt is too long" error, and earlier models return a validation error for the oversized sum.